**Worked example: a registration form with the Tally plugin for Claude**

Suppose an organizer wants a sign-up form for a weekend workshop and has added the Tally plugin from the Claude marketplace.

*Describing the form.* According to the plugin's listing, the starting point is a plain-English description of what is needed. The organizer might write: "I need a registration form for a Saturday pottery workshop, with a choice of morning or afternoon session." The listing says the app then generates clear, well-structured questions that can be used immediately, and it claims the step from idea to ready-to-build form takes seconds.

*Rearranging the structure.* If the organizer wants to change the draft, the plugin's tool list contains names that match that kind of edit. Five refer to blocks: `create_blocks`, `configure_blocks`, `list_blocks`, `move_blocks` and `remove_blocks`. Four refer to pages and questions: `reposition_questions` and `remove_questions`, along with `reposition_pages` and `remove_pages`.

*Adjusting logic and appearance.* A further five tools have names pointing to how a form behaves and looks. They are `apply_logic`, `set_column_layout`, `extract_brand`, `inspect_custom_css` and `update_custom_css`.

The listing presents these tools by name without describing their parameters, so the pairing of tasks and tools in this example follows from the names alone.